Allow, ask or block: those are the three choices, made per tool, that determine what a connector may do when a team uses Anthropic's sales plugin. The choice is configured on the connector itself. Anthropic's CONNECTORS.md file for the plugin, in the knowledge-work-plugins repository, covers this under the heading "Permissions" and states that the plugin's skills never exceed what was chosen there.